The AppFollow AI Toolkit plugin carries the Verified developer tier in the Claude marketplace. According to the marketplace, Verified plugins come from developers whose identity Anthropic has verified, so the label refers to the developer's identity. The listing places AppFollow AI Toolkit in three categories: Product, APIs and Websites.